**Servers for self-hosted Claude Managed Agents ran fine under our memory cap before. On 0.20.0 they won't start in the same Kubernetes cluster. Did the requirement go up?**

It did. Each 0.20.0 server needs 6 GiB allowed, and it doesn't start if a quota or policy caps memory below that.

You have two options. Raise the quota or policy to allow 6 GiB for each server, or set `server.resources.limits.memory` to `4Gi`. The `4Gi` value keeps the old limits on both memory and session size. It's a chart value, so it goes in your server values file outside `server.config`.